A museum archivist has installed a Claude plugin to work on a large set of digitized photographs. He has no commands memorized and asks a colleague what he is supposed to type.

With the FiftyOne plugin, which works with Voxel51's open-source FiftyOne platform, users ask naturally for what they need after installing. Its listing in the Claude plugin marketplace suggests prompts that include these:

```
Find and remove duplicate images in my dataset
Run object detection on my dataset using a Zoo model
Evaluate my model predictions against ground truth
Curate my dataset for training
Create an embeddings visualization of my dataset
Scaffold a new FiftyOne plugin
```

An archivist with repeated scans would begin with the first prompt. One condition applies: the FiftyOne MCP Server (`fiftyone-mcp`) must be running for dataset operations.